# Three kinds of tool result compared

A custom tool call on the Claude Messages API can receive more than one `tool_result` when it is handled as an async tool. The first result decides this: `status: "running"` makes the call async, while a first result without `status` is final and admits nothing later. The `status` field isn't allowed at all in batch processing.

| | Final first result | Running result | Final late result |
| --- | --- | --- | --- |
| `status` | None, `completed` or `failed` | `running` | Not needed |
| `tool_reference` blocks | Allowed | Not allowed | Not allowed |
| More results afterward | No | Yes | No |

**Addressing.** A late result is a `tool_result` block that reuses the earlier call's `tool_use_id` and is added to the next `user` message. That message can answer a call to the `wait` tool too:

```json
[
  { "type": "tool_result", "tool_use_id": "toolu_09", "content": "A result arrived." },
  { "type": "tool_result", "tool_use_id": "toolu_04", "content": "Job 58: crawl finished, 3 broken links." }
]
```

**Content.** Running and late results accept what any `tool_result` accepts, apart from `tool_reference` blocks. A tool that returns those blocks has to finish first and then deliver them in one final result, as the call's first result.

**Closure.** The final result closes the call. If the crawler emits another log line afterward, the application discards it.

**Trust.** Seeing "Job 58" at the start of a late result says nothing about the safety of what follows. The block is still tool output, here text gathered from crawled pages, and it must be handled as untrusted.